**Asana's advanced task search endpoint**

`GET /workspaces/{workspace_gid}/tasks/search` is the advanced task search of the Asana REST API, and it is premium only. The asana-api skill in anthropics/claude-tag-plugins lists its filters, which include custom-field predicates, and its two sort parameters:

```
filters: text, assignee.any/.not, projects.any/.all/.not,
         sections.any, tags.any, completed,
         due_on/due_on.before/.after, created_at.*, modified_at.*,
         is_subtask, custom_fields.{gid}.*
sort_by: due_date, created_at, completed_at, modified_at, likes
sort_ascending
```

`sort_by` takes one of the five values shown.